For people and organization data in Claude, five tool names are relevant: `find-employees`, `find-reports`, `find-ancestors`, `list-departments` and `whoami`. They sit alongside tools named for reviews, updates, feedback, goals, grow competencies and one-on-ones. All of them belong to the Lattice plugin, listed on the Claude marketplace, which connects performance-management context from Lattice into Claude.